**How to prepare an Inference hooks server for Send file content**

In a Claude Enterprise organization, Inference hooks send signed requests called frames to your AI security server, which returns allow or deny. File checks (beta) add file frames for uploads, and the **Send file content** setting puts the file itself in the frame. Complete these steps before an Owner turns it on.

1. **Settle the body limit.** No frame of any kind exceeds 64 MiB, and requests arrive uncompressed. Your server must accept bodies up to 64 MiB. If it can't, an Owner must lower **Largest file size (MB)** until file frames stay under what the server takes.
2. **Allow for encoding growth.** Content makes a frame roughly a third larger than the file. At the default size limit of 30 MiB, expect frames of up to about 40 MiB. A file frame with no content is small, and prompt frames don't shrink when the file limit is lowered.
3. **Check the server's default.** Many servers ship with far lower body limits. Rejecting a file frame, with HTTP `413` or otherwise, is a webhook failure rather than a verdict, so under the failure handling option **Allow the request** the file proceeds uninspected. Outside shadow mode such failures count toward the circuit breaker, and a trip stops prompt checks as well.
4. **Handle both content shapes.** With `content.type` `base64`, `data` holds the whole file as the upload route received it, in padded RFC 4648 section 4 base64. With `not_sent`, `reason` is `not_supported` (this upload route doesn't send content), `not_enabled` (the organization hasn't turned content on), or `null` if neither fits.